**Q: I'd like to run Claude Managed Agents sessions on my own infrastructure. Does Anthropic publish working examples anywhere?**

Yes. The claude-quickstarts repository on Anthropic's GitHub has a directory, `managed-agents/self-hosted-sandboxes`, with demos of running Managed Agents sessions on infrastructure you control. They fall into two groups. In the four poller demos, a host process polls for sessions: `docker/` and `docker-memory/` use plain Docker containers on the host, `archil/` uses Archil persistent sandboxes with a shared disk, and `openshell/` uses NVIDIA OpenShell sandboxes governed by a policy file. Five more variants are started by a webhook instead of a poller, each on a provider's compute: `cloudflare-containers/`, `cloudflare-worker/`, `daytona/`, `modal/` and `vercel/`.